To manage the users, seats or settings of one particular organization in Claude for Government, a tenant administrator goes to the Organizations page, which lists every workspace in the tenant, and clicks the name of the one in question. That click puts the administrator in the role of an Owner for that organization. What opens is called the organization admin view.